Someone who receives a shared workbook may see a first tab listing exchanges with Claude, one per row, each giving a date, a summary of the request, Claude's actions, and the outcome. Claude for Excel adds those rows while its session logging setting is enabled. Because the tab is regular workbook content, it goes wherever the file goes and remains in place after logging is disabled, disappearing only when a person deletes it. The tab is named `Claude Log`.